**"Characters 0 to 20" of which file?**

A range alone is ambiguous when a request to Claude holds two plain text documents, since both have a character 0. The same applies to page 5 when two PDFs are attached, or block 0 when two custom content documents are. The Claude API resolves this by naming the document inside each citation. A position number, starting at 0 for the first document, comes in `document_index`, and a readable name comes in `document_title`. All three citation types (`char_location`, `page_location` and `content_block_location`) carry that pair.